Building a recipe question-answering prototype in Python, Sofia has created a Claude model object and an embedding model object. She notices that the indexing and querying lines she plans to copy never mention either one, and she starts guessing at arguments to thread them through.

The Claude Cookbook notebook "RAG pipeline with LlamaIndex" (March 1, 2024) handles this with the LlamaIndex `Settings` object. It assigns the language model (Claude Opus 5.5), the embedding model and a chunk size there, before loading or indexing any data:

```python
from llama_index.core import Settings
from llama_index.embeddings.huggingface import HuggingFaceEmbedding
from llama_index.llms.anthropic import Anthropic

llm = Anthropic(model="claude-opus-5-5")
embed_model = HuggingFaceEmbedding(model_name="BAAI/bge-base-en-v1.5")

Settings.llm = llm
Settings.embed_model = embed_model
Settings.chunk_size = 512
```

The notebook's later calls, such as `VectorStoreIndex.from_documents(documents)`, take no model arguments. Sofia drops her guessed arguments and makes the three assignments, including the chunk size of 512.